**Does deleting a Claude Tag bundle cut off its credentials immediately, and does it wipe history too?**

A bundle holds credentials that Claude Tag uses in the places where the bundle applies. Choosing **Delete bundle** from the menu on the bundle's page revokes those credentials everywhere it applied, but the cutoff may not be instant: running sessions may keep a revoked credential for a short window before the change propagates.

History is left alone. The credentials are removed, while memory, routines, and transcripts stay. Check your channel rules before deleting, because if the bundle was a channel rule's only bundle, the rule's environment is removed along with it. A bundle that a channel rule names can be deleted only by an Owner.